# Reading and changing a user profile's Google data controls in Python

A user profile's data controls for the Google provider are found at /v1/user_profiles/{user_profile_id}/providers/google/data_controls. A GET on that path reads them and a POST changes them, with a `BetaGoogleManagedDataControls` object as the result in each case. The Anthropic Python SDK mirrors the path in its attribute chain, under the `beta` namespace: the GET is `retrieve(user_profile_id)` and the POST is `update(user_profile_id, **params)`, both on `client.beta.user_profiles.providers.google.data_controls`.

```python
controls = client.beta.user_profiles.providers.google.data_controls   # client is the SDK client
controls.retrieve(user_profile_id)           # GET -> BetaGoogleManagedDataControls
controls.update(user_profile_id, **params)   # POST -> BetaGoogleManagedDataControls
```